**The `BetaTunnel` object**

`BetaTunnel` is the object that represents an MCP (Model Context Protocol) tunnel in the Claude API, and Create Tunnel (`POST /v1/tunnels`) returns one. It has six fields: `type`, which is always `"tunnel"`, plus `id`, `archived_at`, `created_at`, `display_name` and `domain`. The Tunnels API that returns it is in research preview, requires the `anthropic-beta: mcp-tunnels-2026-06-22` header, and may change without a deprecation period. The example below holds placeholder values.

```json
{
  "id": "id",
  "archived_at": "2019-12-27T18:11:19.117Z",
  "created_at": "2019-12-27T18:11:19.117Z",
  "display_name": "display_name",
  "domain": "domain",
  "type": "tunnel"
}
```